Cache diagnostics is a Claude API feature that left beta on September 23, 2026. From that date, the `cache-diagnosis-2026-04-07` beta header is no longer required. A Messages request opts in by including the `diagnostics` object. Existing code that still sends the old header needs no urgent change, because those requests work as they did before.